**Does setting header-only injection also limit which domains get my key?**

It doesn't. An `environment_variable` credential in a Claude Managed Agents vault (beta) has two separate scopes on the substitution of its placeholder with the real secret, and neither affects the other. The `allowed_hosts` list inside `networking` decides which destination hosts the secret can be substituted for. The `injection_location` object decides which parts of the request, `header` or `body`, receive it. To restrict both, set both:

```json
"networking": {"type": "limited", "allowed_hosts": ["api.notion.com"]},
"injection_location": {"header": true}
```

With these values at creation, the secret appears only in header values of requests bound for `api.notion.com`. Note that `allowed_hosts` governs use of the secret, not network access: the domain must also be allowed at the environment level.